**Q: While we wait for Enterprise Frontier Safeguards, do we get anything in the meantime? On which models?**

Yes, if you are an eligible customer. Anthropic's announcement of September 1, 2026 said that until Enterprise Frontier Safeguards (EFS) is ready, eligible customers get zero data retention on two models: Claude Fable 5 and Claude Fable 5.1. The arrangement covers the period before EFS is ready, and EFS was scheduled to start rolling out later that fall. Anthropic's stated first step was to request access to EFS with the form in the announcement.